**Q: I've listed my Git MCP tools in `allowed_tools`. How do I make sure the agent actually uses them and doesn't just run git commands in a shell?**

Block the other routes with `disallowed_tools`. To ensure that an agent uses only its MCP (Model Context Protocol) tools, and not Bash with git commands, the Claude Cookbook's observability example for the Claude Agent SDK in Python sets both lists in `ClaudeAgentOptions`:

```python
from claude_agent_sdk import ClaudeAgentOptions

options = ClaudeAgentOptions(
    model="claude-opus-5-5",
    mcp_servers=git_mcp,
    allowed_tools=["mcp__git"],
    disallowed_tools=["Bash", "Agent", "WebSearch", "WebFetch"],
)
```

`git_mcp` is the dictionary defining the Git MCP server. The disallowed list covers Bash, the subagent tool and the two web tools. Note that the subagent tool is called "Agent", and was named "Task" before claude-agent-sdk 0.2.